An outcome in Claude Managed Agents is defined by way of a `define_outcome` event, and it has an evaluation state. A developer looking for that state in the beta Sessions API on the Claude platform finds it, one outcome at a time, in the object named `BetaManagedAgentsOutcomeEvaluationResource`.